A repair-guide assistant for wind-turbine technicians runs on a laptop with a weak cellular link. Answers stream in from the Claude API, and now and then the connection dies halfway through a procedure. The developer expected an automatic second attempt, and none comes.

The app uses the Python SDK's message thread helper (`anthropic` 2.2.0 or later), which manages the beta Messages API feature that holds a conversation server-side. The helper replays the conversation once on `thread_not_found`, `thread_already_continued` or `thread_continue_in_flight`, but it does not retry a dropped stream. That step belongs to the application. To re-send the interrupted turn, call the send method with no messages:

```python
reply = thread.send()
```

Here `thread` is the object returned by `client.beta.messages.thread(...)`. The technician's question is not passed again. The helpers in the other SDK languages work the same way.